**Q: Is it true that one EvenUp customer said its revenue grew 400% in a single year?**

Yes, an Oregon law firm's team reported that figure. The firm uses EvenUp, the AI platform for personal injury practices in which Claude models do the reading, extraction and reasoning. According to Anthropic's EvenUp case study, the firm's drafting turnaround fell from months to days, and its team said revenue had grown 400% in one year. The revenue number is the firm's own report and describes that one practice, not EvenUp's customers as a group.